**Q: If Claude assembles a meeting prep doc from half a dozen systems, how would I tell how fresh each piece of data is? I'm looking at the Claude for Financial Advisors plugin.**

Check the Data Note near the top. In the plugin's fictional Miller sample of a `/pre-meeting` document, the Data Note lists each system with its as-of date: CRM and portfolio platform as of 2026-09-25, meeting notes through 8/02, email through 9/25, planning platform plan last updated 2026-05-14, and portfolio analytics platform run 2026-09-25. It also records the analytics subject, built from that day's holdings and saved as *Miller — Pre-Meeting 2026-09-25*; the amount the figures were computed on, $2.4M, with nothing excluded; and the reference model, the assigned 60/35/5, as of 2026-06-30. Those values are all illustrative.